A public library extended its Saturday hours, yet the reference-desk agent on Claude Managed Agents still quotes the old closing time from `/branch/hours.md`. The developer tried creating the file again at the same path and got a `409` `memory_path_conflict_error`.

That file is a memory inside a memory store (public beta), which keeps text documents across sessions. Changing an existing memory is the job of `memories.update`, which is addressed by the `mem_...` ID rather than by path. It can change `content`, `path`, or both. In Python, with `mem` holding the existing memory:

```python
client.beta.memory_stores.memories.update(
    mem.id,
    memory_store_id=store.id,
    content="Saturday hours: 9 a.m. to 6 p.m.",
)
```

The conflict error from the failed create also carried the needed ID as `conflicting_memory_id`. The `agent-memory-2026-07-22` beta header is set by the SDK.